A policy manager is about to compare an agency's request for public input against the company handbook, clause by clause, when she notices a line under that item in her regulatory digest. The reg-feed-watcher skill, part of the regulatory-legal plugin in Anthropic's claude-for-legal repository, adds it to the entry for an ANPR (Advance Notice of Proposed Rulemaking) or an RFI (Request for Information):

> Pre-rule. Comment deadline [date]. Route to `/regulatory-legal:policy-diff` only as a pre-positioning analysis (no compliance gap yet).

The line tells her that no requirement exists yet to measure the handbook against. It also primes the policy-diff skill to use its compressed pre-positioning branch instead of a full gap-closure diff. If she does send the item to `/regulatory-legal:policy-diff`, it goes only as a pre-positioning analysis.